Further customizing the Claude 3 models, together with Anthropic, so that they behaved in ways tailored specifically to Perplexity's service was something the answer engine company was excited to do, according to one of its engineers. He also saw immense potential in using Claude as a base model for serving users as well as possible. These remarks, from Anthropic's customer story about Perplexity, belonged to infrastructure engineer Aarash Heydari.